At Aisha's ticketing startup, a one-line code change triggers the full test pipeline, while edits to the coding agent's instructions merge with nothing run at all. She owns CI and wants that gap closed.

The fit is a Claude Code eval suite, a set of real task prompts with checks that define an acceptable result. It runs non-interactively in CI on a schedule and on any change to CLAUDE.md, skills, or hooks, because that configuration steers the agent and deserves the regression testing that code gets.

The example GitHub Actions workflow in Claude Academy's AI-native SDLC playbook, `.github/workflows/agent-evals.yml`, sets both triggers:

```yaml
name: Agent evals
on:
  pull_request:
    paths: ['CLAUDE.md', '.claude/**', 'evals/**']
  schedule:
    - cron: '0 2 * * *'
```

A pull request touching CLAUDE.md, `.claude/`, or `evals/` starts the suite, and the cron line runs it nightly.